**An output cap that few turns exceed**

Out of roughly 18,000 turns in Anthropic's tests, only 7 ran longer than 64,000 tokens, and lifting the output cap to that value did not increase the cost of a solved task. For that reason, 64,000 is the value to give the Claude API's `max_tokens` parameter when attempts are being cut off. The sign of that cutoff is an attempt that finishes with `stop_reason: max_tokens`.